**Two ways to change effort mid-conversation**

Effort, the Claude Messages API control for how many tokens Claude spends on a response, can be changed for later turns by either of two methods. A per-message effort change, available on models that support it, leaves the prompt cache intact. Sending a different top-level `output_config.effort` on the next request also switches the level, but it can invalidate the prompt cache in whole or in part. Cache behavior is the key difference between the two.